Time taken, completeness of the answer and the amount of revising left to do are the three observations that show whether Claude is working hard enough on a recurring task. Gather them once at the default level and once more a single step below it, then repeat for three kinds of task and compare. This is a practical way to find a suitable effort setting in Claude Chat or Cowork.